Two screens share one diagnostic agent at a maker of lab centrifuges. Customers should see brief notes on what the agent is checking. Field technicians also want some idea of how it reasoned its way to a suspected fault.

The agent uses Claude Fable 5.2 on the Claude API, where `thinking.display` decides what appears inside `thinking` blocks. The customer screen fits `"updates"`, which returns a short summary of each progress update that the model writes between tool calls. That value is in beta and needs the `thinking-display-updates-2026-08-18` header. The technician screen fits `"summarized"`, which returns the progress updates along with summarized reasoning.

Rendering works the same way on both screens: display the `thinking` blocks between tool calls whenever they have text. Leaving `display` at its default, `"omitted"`, gives empty blocks and nothing to show.